A setup script for a greeting-card company's verse generator tries to label the directory entry for Claude with Anthropic's web address, `https://api.anthropic.com`, and Azure refuses it. The developer suspects a typo.

The spelling is fine, and the restriction is Entra's. When a team sets up Workload Identity Federation for the Claude API, the audience app registration in Microsoft Entra ID needs an identifier URI. Entra limits `https://` identifier URIs to verified domains of the team's own tenant, so in most tenants a URI such as `https://api.anthropic.com` cannot be registered.

The format to use is `api://<APP_ID>`, built from the registration's own application ID. Entra accepts it everywhere. The corrected script line is:

```bash
az ad app update --id "$APP_ID" \
  --identifier-uris "api://$APP_ID" \
  --set api.requestedAccessTokenVersion=2
```

The same command requests v2.0 tokens, the version that Anthropic's Entra federation setup assumes.